# Walkthrough: pointing Claude Code at Claude Models on Google Cloud (Anthropic managed)

Claude Code 2.1.307 or later can reach Claude through a Google Cloud project that is set up for the Anthropic managed service. There is no need to log in to an Anthropic account or to log out of one. Prompts are billed through Google Cloud Marketplace, as any request to the service is.

Begin with your Google sign-in. Claude Code uses Application Default Credentials (ADC), so they must belong to the account that has `roles/claude.user`. If you signed in with a different account, run `gcloud auth application-default login` again and choose the right one.

Next, open your user settings file, `~/.claude/settings.json`. A new file gets this content, with your own IDs:

```json
{
  "env": {
    "CLAUDE_CODE_USE_ANTHROPIC_GOOGLE_CLOUD": "1",
    "ANTHROPIC_GOOGLE_CLOUD_PROJECT": "my-project-id",
    "ANTHROPIC_GOOGLE_CLOUD_WORKSPACE_ID": "wrkspc_01AbCdEf23GhIj"
  }
}
```

In an existing file, keep the other settings and add the three variables to the `env` block, creating the block if it is absent. The first variable directs model requests to this service, while the second and third identify the project and workspace.

Now run `claude` and enter `/status`. Expect `on Google Cloud` within the `API provider` line, and your saved IDs on the `GCP project` and `Workspace ID` lines. Finish by sending `Hello, Claude`; a reply shows that the credentials and the IAM role work.

One exception affects that last test. With `GOOGLE_APPLICATION_CREDENTIALS` set, Claude Code ignores your sign-in and uses the file that the variable names, even when a reply comes back. Exit, run `unset GOOGLE_APPLICATION_CREDENTIALS` in the same terminal, and start Claude Code again.